Kwame, a backend developer, has been taking the Claude Academy course "AI Capabilities and Limitations" during lunch breaks. He has finished the four core topic sections, which are Next Token Prediction, Knowledge, Working Memory and Steerability. Having studied each topic separately, he wonders whether anything in the course brings them together and points to what comes afterward.

The part he is looking for is named "Putting it all together and next steps". It comes after the four core topic sections and includes two lessons, "When Properties Collide" and then "Next Steps". In the lesson list, "When Properties Collide" appears after "Try It Out: Steerability".

Kwame should return to the course at academy.claude.com, open "When Properties Collide", and continue to "Next Steps". The Course Quiz and the completion badge are listed after those two lessons.